**Q: We have a long portfolio sweep planned with the code-modernization plugin. I assume that if my session crashes halfway, every system has to be surveyed again, and that each agent works out its own size score?**

Neither assumption holds. In the portfolio workflow of Anthropic's code-modernization plugin for Claude Code, launched by `modernize-assess --portfolio <parent-dir>`, a sweep that dies midway can be relaunched with `resumeFromRunId`, and the systems that had already finished return from cache.

As for the score, each survey agent returns a row of metrics, and the workflow itself computes the COCOMO index, a relative size measure for ranking systems, in code. That keeps every row on the same formula.